With the quarterly donor-report schedule saved, a food bank's developer opens a blank file for the application code. She starts pasting in the send-and-stream loop from her chat project, and the first real run is eleven weeks away.

That loop does not fit a scheduled deployment in Claude Managed Agents, because there is no per-run kickoff to send. The runtime code has three other pieces:

1. A manual trigger, `POST /v1/deployments/{id}/run`, which starts a run now and doubles as the smoke test.
2. A fetch helper that takes the latest `deployment_runs` entry, reads its `session_id`, builds the Console URL and calls `files.list(scope_id=session_id)` for the artifacts.
3. Handling for paused tool calls, since nobody streams a scheduled session and a call awaiting approval would wait indefinitely.

Deployments are newer than the rest of Managed Agents, so she confirms that her Python SDK exposes them with `hasattr(client.beta, "deployments")`.